Turn spans map to periods of `running`, one span per period. That is the OpenTelemetry rule for Claude Managed Agents sessions with async tools (beta header `managed-agents-2026-04-01`). A turn that goes idle at `requires_action` leaves `running`, so that turn has more than one turn span. The name can mislead: the number of turn spans is not always the number of turns.